**A furious message about a broken install came back from our `claude-haiku-5-5` classifier with a label about the complaint, so the technical team never saw it. Fixable?**

Yes, through the prompt. When customers express dissatisfaction, a Claude ticket classifier might prioritize addressing the emotion over solving the underlying problem. The remedy is to give directions on when customer sentiment should be prioritized and when it should not.

If your routing should disregard sentiment, one example direction can be added to the classification prompt in Python:

```python
sentiment_rule = (
    "Ignore all customer emotions. Focus only on analyzing the intent of the "
    "customer's request and what information the customer might be asking for."
)
```

That wording is just one option. If sentiment matters for some of your tickets, state in the prompt when it does.